Two tools sit behind a library's lending agent: one searches the catalogue, the other charges late fees. The TypeScript developer wants to start from Anthropic's ready-made example instead of writing the event handling from scratch, and wonders whether it's enough.

The example is "Reference: Custom Tool Loop", available for Python and TypeScript. It works with Claude Managed Agents async tools, the setting (`async_tools` with type `enabled`, chosen at session creation) that lets the agent continue while calls run. It keeps no record of which calls were started or answered, and several idle events can list the same call.

If every tool were safe to repeat, like the catalogue search, the loop could stay as it is. A fee charged twice is not harmless, so this client needs the record added: each call's event ID saved before the start, and its result saved before the send, in storage that outlives the client.